**Q: I administer our Claude Enterprise organization. Is there an API that shows the custom instructions our members have saved?**

The Compliance API has an endpoint for this, announced October 15, 2026, and in beta for Claude Enterprise organizations:

```
GET /v1/compliance/organizations/{org_uuid}/user_preferences
```

It returns the text each organization member saved in two places: **Instructions for Claude** in claude.ai and **Global instructions** in Cowork. Authenticate with your existing Compliance Access Key and the `read:compliance_user_data` scope.

Be careful when a result looks empty. Since January 5, 2027, the endpoint withholds saved instructions for some members who were part of a domain claim or who started moving their personal account's data into an organization. Those members appear to have no instructions, even if they save new ones later.